Checkly MCP, the official MCP (Model Context Protocol) server from Checkly, is described in its Claude marketplace listing as a way to inspect several parts of a Checkly account. The listing names seven of them: checks, test sessions, Rocky root cause analysis, result assets, status pages, incidents and account context. An agent connected to the server can look into each of these, according to that description.